A graduate researcher runs a cell that transcribes a fieldwork recording. It prints a success message, yet the folder looks empty, and she is about to run everything a second time.

She only needs to wait. In the Claude Cookbook's Deepgram notebook (Python, published April 10, 2024), there may be a small delay between the transcription cell finishing and the JSON file showing up in the content directory. The delay is normal, and the file appears after a few moments. The cell saves Deepgram's response like this:

```python
TRANSCRIPT_FILE = "transcript.json"

with open(TRANSCRIPT_FILE, "w") as transcript_file:
    transcript_file.write(response.to_json(indent=4))
print("Transcript JSON file generated successfully.")
```

`response` is the result of Deepgram's `transcribe_file` call, and `to_json(indent=4)` turns it into indented JSON. Later cells read `transcript.json` to print the transcript and to send it to Claude for interview questions.